A podcast-transcript indexing pipeline recently moved from a stored key to short-lived tokens. Since then, the per-key report for its Claude Console organization shows the pipeline's old key at nothing, while a line with no key ID keeps growing.

That line is where keyless traffic lands. The Usage and Cost Analytics API (beta) reports `api_key_id: null` for any request made without an API key. Examples include requests from the Claude Console and requests authenticated with a Workload Identity Federation token, the short-lived credential the pipeline now uses.

The traffic can still be traced through `actor`, the dimension that says who a request is attributed to. For a Workload Identity Federation token, the `actor` is the service account that the token acts as. Changing the report from `group_by[]=api_key_id` to `group_by[]=actor` puts the pipeline's usage under that service account.